A deployment is the Claude Managed Agents resource (beta) for a scheduled agent, and it is created during setup, not at runtime. With the `ant` CLI, its file joins the same command as the agent and environment:

```sh
ant apply agents/<name>.md environments/<name>.yaml deployments/<name>.md
```

With an SDK version that exposes deployments, call `deployments.create()` with `schedule`, `initial_events` and `async_tools` once the agent and environment IDs exist. The runtime code is then not a session loop, because no per-run kickoff has to be sent.